To report a problem with an Agent Skill without hiding unrelated mistakes in the request, wrap the Claude Messages API call in a `try` block and inspect the error text. In the Python SDK, handle the failure yourself when the text contains `"skill"`, and re-raise it otherwise. The exception class to catch is `anthropic.BadRequestError`.

```python
client = anthropic.Anthropic()

try:
    response = client.messages.create(
        model="claude-opus-5-6",
        max_tokens=4096,
        container={
            "skills": [{"type": "anthropic", "skill_id": "xlsx", "version": "latest"}]
        },
        messages=[{"role": "user", "content": "Analyze sales data"}],
        tools=[{"type": "code_execution_20250825", "name": "code_execution"}],
    )
except anthropic.BadRequestError as e:
    if "skill" in str(e):
        print(f"Skill error: {e}")
    else:
        raise
```